A recruiting assistant's developer keeps a hand-written list of the tools he marked as needing sign-off, and shows an approval prompt only for names on that list. Occasionally the agent stalls on a tool that isn't listed, with no prompt on screen.

The list mirrors the configured policy, which is the wrong thing to check in Claude Managed Agents. A call needs the client's decision when its tool has `permission_policy: { type: 'always_ask' }`, and also when the tool has `{ type: 'auto' }` and the server reached no determination. The tool-use event reports the outcome, so gating on `evaluated_permission === 'ask'` covers both cases.

This TypeScript condition replaces the list lookup inside the stream loop:

```ts
if (
  (event.type === 'agent.tool_use' || event.type === 'agent.mcp_tool_use' || event.type === 'agent.custom_tool_use') &&
  event.evaluated_permission === 'ask'
) {
  // get a decision, then send user.tool_confirmation
}
```